**Q: At my company every product team ships its own agent and a platform team wires them together. I suspect our architecture is just our org chart. Does Anthropic see that elsewhere?**

Your suspicion matches a pattern Anthropic describes in "Building agents: When to fold subagents into your main agent loop" (October 22, 2026). It says enterprises too often give each team or problem type its own subagent, so the agent architecture becomes a copy of the org chart, which it calls Conway's law at work. The usual path starts because a separate team owns each capability. Each team builds its own agent, and a central platform team then builds an orchestrator on top. The result can take several structures, including orchestrator-subagent or a single agent with specific agents exposed as MCP tools. Anthropic says this looks like the simplest solution but introduces immediate complexity.